**Claude Opus 4.1 and batch inference jobs: Bedrock's two exclusions**

Claude Opus 4.1 and batch inference jobs are the two cases on Amazon Bedrock where the user profile ID, which attributes a request to an end customer, must be left out. Claude Opus 4.1 is the one model that doesn't accept the ID, and a request to it that includes `user_profile_id` can fail with a `400`. Batch inference jobs should also be submitted without the ID. In both cases, the requests aren't attributed to an end customer.